The Atlassian MCP plugin, which connects Claude Code to Atlassian Cloud products such as Jira and Confluence, offers skills, each named with a leading slash and aimed at one task. The available skills named in its Claude marketplace listing include these five:

```
/capture-tasks-from-meeting-notes
/spec-to-backlog
/generate-status-report
/search-company-knowledge
/triage-issue
```